Printing the value from a status check, a perfume shop's developer hopes to see the scent descriptions that Claude was asked to write in bulk. The value has an id and a status, and the developer is looking in the wrong call for the text.

The Message Batches API in the Anthropic Rust SDK separates the batch from its outputs. `batches.create` and `batches.retrieve` both return the Message Batch object, with fields such as `id` and `processing_status`. The per-request outputs come from `batches.results`, called once the batch has ended and read line by line:

```rust
let mut results = batches.results(&batch.id).await?;
while let Some(line) = results.try_next().await? {
    let id = line.custom_id;
    // match on line.result
}
```

The loop finishes when `try_next` yields `None`. Lines arrive in any order, so `custom_id` identifies the perfume, and `line.result` is a `MessageBatchResult` to match on.